**Q: How do I pull all the text out of a PDF in JavaScript, page by page?**

The pdf skill's REFERENCE.md in Anthropic's anthropics/skills repository does this with pdfjs-dist, the package for PDF.js, Mozilla's JavaScript library for rendering PDFs in the browser. It loads the file with `pdfjsLib.getDocument` and awaits the loading task's `.promise`. A loop then runs from page 1 to `pdf.numPages`, fetching each page with `pdf.getPage(i)`. On each page, `page.getTextContent()` returns text items, and their `item.str` strings are joined with spaces.

```javascript
import * as pdfjsLib from 'pdfjs-dist';

async function extractText() {
    const loadingTask = pdfjsLib.getDocument('document.pdf');
    const pdf = await loadingTask.promise;
    let fullText = '';

    for (let i = 1; i <= pdf.numPages; i++) {
        const page = await pdf.getPage(i);
        const textContent = await page.getTextContent();
        const pageText = textContent.items
            .map(item => item.str)
            .join(' ');
        fullText += `\n--- Page ${i} ---\n${pageText}`;
    }
    return fullText;
}
```